**Q: I'm writing a logging wrapper around Claude's batch calls in Python. Which attributes does the batch object expose?**

The example output in the Claude Cookbook's batch processing tutorial (October 8, 2024) prints the object returned by the Python SDK's beta call `client.beta.messages.batches.retrieve(batch_id)` for the Message Batches API. It is a `BetaMessageBatch` with nine fields:

- `id`
- `cancel_initiated_at`
- `created_at`
- `ended_at`
- `expires_at`
- `processing_status`
- `request_counts`
- `results_url`
- `type`

The value of `type` was `message_batch`. Your wrapper should allow for empty values: `cancel_initiated_at` was `None` throughout that run, while `ended_at` and `results_url` were `None` until the batch ended. `request_counts` is a nested `RequestCounts` object that tallies the batch's requests by state.